**What do `H:` and `A:` mean in the `EXAMPLES` string of Anthropic's Python support bot for Claude?**

They label speakers: `H:` marks what the customer says, and `A:` marks the assistant's reply. In Anthropic's customer support agent guide, `EXAMPLES` is a single string constant that starts with the line "Here are a few examples of how you can interact with customers:". Every exchange then sits inside its own numbered tag pair, running from `<example 1>...</example 1>` to `<example 5>...</example 5>`. Trimmed to one shortened exchange, it reads:

```python
EXAMPLES = """
Here are a few examples of how you can interact with customers:

<example 2>
H: Hi, what are your business hours?

A: Our business hours are Monday to Friday, 9 AM to 5 PM EST.
</example 2>
"""
```

Both the opening and closing tags carry the number.